The `x-amzn-requestid` header holds the AWS request ID on responses from Claude Platform on AWS. Of the two request IDs in such a response, it is the primary one, and it is indexed in CloudTrail, so it is the value for CloudTrail lookups. Anthropic SDK code reads it through a raw-response accessor, the feature that exposes response headers. In Python that accessor is `with_raw_response`.